A developer upgrades the Claude client library for Python and wants proof that the application now runs the new release. The reliable check happens inside the application's own process, since that process shows the version really in use. The Anthropic Python SDK exposes this value as `anthropic.__version__`:

```python
import anthropic

print(anthropic.__version__)
```

Seeing the old number here means the environment is still using the earlier release.